**Where the vaults are, and when to stop paging**

Code that processes a vault listing from the Claude API needs to locate the vaults and to know whether more are waiting. The vaults for the current page sit in an array of `BetaManagedAgentsVault` objects named `data`. Whether more exist is shown by a second field, which contains a token string such as `page_MjAyNS0wNS0xNFQwMDowMDowMFo=` while results remain and null once they run out. That field is `next_page`. These two fields make up the response of the beta List Vaults endpoint, `GET /v1/vaults`.